**`ui.render hook skipped` in Claude Code mods**

A `hook skipped` line reports that a mod's `ui.render` hook failed, naming the mod and the rule that its element tree broke. The hook fails, and its drawing doesn't show, when the tree gives an element a prop it doesn't take or puts a child where none goes. For a `Text` in a pane with a prop named `bogusProp`, Claude Code's line is:

```text
my-mod: ui.render hook skipped: returned the wrong shape (a tree Pane refuses: Text prop "bogusProp" is not allowed)
```